Chart 1 of the time chart in the claude-tag-oncall plugin's charts reference is the overview. It has one swimlane per lane (a lane being a layer role such as caller or worker), in outermost-first order, on a shared absolute-time x-axis. An "as of" marker sits at the right edge, and the chart carries an on-chart legend. The caption names the lanes and says what each colour means.